An organization on a Claude Team plan, a Claude Enterprise plan, or a Console organization may want its people to sign in to Claude through the company identity provider. If that organization runs PingOne or PingFederate, it can connect either product to Claude. This connection is Claude's single sign-on (SSO) setup for Ping Identity.